# Worked example: reading a tool search stream from the Claude Messages API

The tool search tool runs on Anthropic's servers and finds deferred tools, meaning those sent with `defer_loading: true`. When streaming is enabled, its activity appears among the stream's events. In this example, Claude searches for a weather tool with the regex variant.

**Step 1: the call opens.** A `content_block_start` event delivers a `server_tool_use` block.

```sse
event: content_block_start
data: {"type": "content_block_start", "index": 1, "content_block": {"type": "server_tool_use", "id": "srvtoolu_xyz789", "name": "tool_search_tool_regex"}}
```

**Step 2: the pattern streams in.** It travels in the `partial_json` field of an `input_json_delta`.

```sse
event: content_block_delta
data: {"type": "content_block_delta", "index": 1, "delta": {"type": "input_json_delta", "partial_json": "{\"pattern\":\"weather\"}"}}
```

The pattern `weather` is far below the ceiling of 200 characters for a regex. BM25 queries, the input to the other built-in search variant, may run to 500 characters.

**Step 3: a pause.** The stream waits while the search executes.

**Step 4: the results arrive.** They come in another `content_block_start` event, whose `tool_use_id` repeats the ID from step 1.

```sse
event: content_block_start
data: {"type": "content_block_start", "index": 2, "content_block": {"type": "tool_search_tool_result", "tool_use_id": "srvtoolu_xyz789", "content": {"type": "tool_search_tool_search_result", "tool_references": [{"type": "tool_reference", "tool_name": "get_weather"}]}}}
```

This search found one tool. Since its input had no `limit`, the default applied, and `tool_references` could have held up to 5 matches. Claude can set `limit` to any integer between 1 and 10,000.

**Step 5: work resumes.** Claude continues with the discovered tool, `get_weather`.